**We mark a job complete on any `span.outcome_evaluation_end`, yet the agent sometimes keeps working. Why?** Claude Managed Agents.

That event closes one grading cycle, which isn't always the last. In Managed Agents (beta), a grader scores the work against your rubric, and the event's `result` tells you what follows:

- `satisfied`: the session moves to `idle`.
- `failed`: the session moves to `idle`. The rubric didn't apply to the deliverables.
- `max_iterations_reached`: one final acknowledgment turn occurs, with no further evaluation, and then the session moves to `idle`.
- `needs_revision`: the agent begins another iteration cycle.

Continued work most likely follows `needs_revision`, so don't close the job on that value. A fifth value, `interrupted`, is emitted when the session is interrupted while an outcome is active.